**Half my team lives in the terminal and the other half never leaves their editor. Would Factory's Droids work for both groups?**

Yes, both are covered. Droids, the Claude-powered agents in the Factory software engineering platform, operate across five environments: the terminal, the IDE (integrated development environment), the web, the desktop and CI/CD (continuous integration and delivery pipelines). Your terminal users and your editor users fall under the first two. As for what the agents know while they work, Droids use context from repositories and from connected tools. The tools that Factory connects to include Jira, Notion, Slack and GitHub.